**`ttlMs` lives in the JSON body, not in HTTP headers**

`ttlMs` is the time-to-live field, in milliseconds, that SEP-2549 (created 2026-04-09, Final) places inside the JSON response body of Model Context Protocol (MCP) results:

```
{ tools: [...], ttlMs: 300000 }
```

HTTP-based transports could theoretically have used `Cache-Control` headers instead. The proposal rejected that because MCP is transport-agnostic: it also operates over stdio and supports pluggable transports where HTTP headers may not be available. A field in the body works uniformly across all of them. The current MCP specification, rather than the proposal, carries the authoritative requirements.